A fallback credit token is the value that a Claude refusal can return, under the fallback credit beta, for a retry on another model to redeem. Its binding depends on the platform. Claude Models on Google Cloud (Google managed) has no workspaces, and neither does Amazon Bedrock, bedrock-runtime included. On those platforms the token is bound to your caller identity.